**First time trying this: how do I get Claude Code Desktop to actually run my iOS app? Does my project need special setup?**

Any project that builds an app for the iOS Simulator works. In Claude Code Desktop on macOS, open the **Code** tab and start a session with your app's project as the project folder. Then phrase your task around running or verifying the app, like this:

```text
Build the app and run it in the simulator to check the onboarding flow.
```

When the app starts in a simulator, the iOS Simulator pane opens next to the conversation and streams the device screen live. The pane is in public beta, and it needs Xcode with the iOS platform installed.